`medium` is the default effort level of Claude Opus 5.6. Claude Sonnet 5.6 has the same default, so a migration between those two models leaves it unchanged. The default is lower than that of Claude Opus 5, Claude Opus 4.8, Claude Opus 4.7, Claude Sonnet 5 and Claude Sonnet 5.5. Effort matters for thinking, which is always on in Claude Opus 5.6: lowering the level gives less thinking.